# Worked example: what an `--on-work` script receives

A team running self-hosted Claude Managed Agents (beta) wants each session handled by a separate process that it launches itself. It starts the `ant` CLI poller, the command that claims work items from the environment's queue, with a script:

```bash
ant beta:worker poll --on-work ./handle-work.sh
```

With this flag, the poller stops running tools in process. It calls `handle-work.sh` once for every work item it claims and delivers data over two channels: session details arrive as environment variables, and the work item itself arrives as JSON on standard input.

Before building anything, the team writes a version that only inspects its inputs:

```bash
#!/bin/bash
work_item_json="$(cat)"   # the work item, as JSON

echo "environment: $ANTHROPIC_ENVIRONMENT_ID"
echo "session:     $ANTHROPIC_SESSION_ID"
echo "work item:   $ANTHROPIC_WORK_ID"
```

The variables have different origins. `ANTHROPIC_ENVIRONMENT_ID` and `ANTHROPIC_ENVIRONMENT_KEY` are values the team configured on the worker host, and the poller forwards them. `ANTHROPIC_SESSION_ID`, which names the session behind the claimed item, and `ANTHROPIC_WORK_ID`, which names the item, are set by the poller.

One variable is not provided. `ANTHROPIC_WORK_SECRET` carries the work item's secret for its session, and the poller leaves it unset, so setting it is the team's job.

In the finished version, the script starts a sandbox for the session and uses `ant beta:worker run` as that sandbox's entrypoint. That command serves the one claimed session and exits afterward.